**If I forget the files beta, does the server just ignore it?**

*I assumed beta headers were optional extras. Our self-hosted Claude Managed Agents server has a file store, so file requests should work either way, right?*

No. The Files API is in preview on a self-hosted server, and the beta is mandatory. Any request that uploads, lists, reads, downloads, or uses a file has to include `self-hosted-files-2026-12-09`. Leave it off and your server returns a `400` error.

The rule reverses for Anthropic's hosted service, which refuses that beta. If one codebase calls both, add the value only when the request is going to your own server.